Linked billing doesn't fall back to charging the product. The feature, in beta since November 17, 2026, lets a product built on the Claude API bill a customer's usage to that customer's Claude Platform organization. If a customer-paid request can't be billed to that customer, Anthropic refuses the request instead of billing the product for it.